Your own certificates, used with no setup token, reduce the image builds that a Claude Enterprise MCP tunnel needs behind a TLS-intercepting forward proxy. `tunnel-gateway` needs no rebuild under either inspection choice. If the forward proxy inspects all connections, add its certificate authority (CA) to `tunnel-client` only. If you exempt the tunnel client from inspection, build nothing and move on to configuring the forward proxy.